Claude Models on Google Cloud (Google managed) and Amazon Bedrock set their own retirement schedules. For Claude Opus 4.5, deprecated on November 23, 2026, this means the dates on those two platforms can differ from January 22, 2027, which is the retirement date Anthropic gave for the Claude API, Claude Platform on AWS, Claude Models on Google Cloud (Anthropic managed), and Microsoft Foundry.